On Monday morning, an IT manager named Olu hears that someone set up a new automation identity in the company's Anthropic organization last week. He asks a developer to find it, and she starts writing code to download every record and sort the list by date.

The sorting step is unnecessary. The Claude API's List Service Accounts endpoint, `GET /v1/organizations/service_accounts`, orders its results by creation time with the newest first. The most recently created service accounts therefore appear at the top of the first page, and older ones follow on later pages reached through the `next_page` cursor.

To see just the latest few, she can set a small `limit`, such as `limit=5`. Archived accounts stay out unless she adds `include_archived=true`. The request needs an OAuth access token with the `org:admin` scope; Admin API keys are not accepted.